**Decision guide: full Claude Desktop or Chat only?**

An agency deploying Claude Desktop for Claude for Government to Windows does not have to wait until every device can run the virtual machine behind Cowork (the app's agentic workspace) and Advanced file analysis in Chat. The setting that makes a partial rollout possible is **Claude Desktop home**, found under Product availability.

**Do the devices meet the Cowork virtualization requirements?** If so, no restriction is needed. If not, have a tenant administrator or organization owner set **Claude Desktop home** to **Chat only** for those devices' users before you deploy the app. A directory group is one way to target them. Plan to reset the setting when the devices catch up.

**Are they virtual desktops?** A virtual desktop is itself a virtual machine, so the app's machine starts only if the hosting platform exposes nested virtualization. Test one desktop per pool with the Cowork readiness check, and offer Cowork and Advanced file analysis in Chat only where it passes.

**What do restricted users keep?** On a current version of the app, the result of **Chat only** is as follows.

| Area | Result |
| - | - |
| Chat | Kept, without Advanced file analysis |
| Code sessions | Unaffected |
| Virtual machine | Not downloaded or started |
| **Additional setup needed** card | Not shown |

**Does anyone work on more than one computer?** **Chat only** attaches to the person, not the hardware. It applies wherever that user signs in, so someone with one unready machine and one ready machine loses Cowork on both.